**I assumed a session can only be titled or tagged once, so my code checks for an existing value before calling `renameSession()` or `tagSession()`. Is that guard needed in the TypeScript Agent SDK?**

Not for safety. Both functions can be called again on the same session without harm. With `renameSession()`, the latest title you set is the one that takes effect, and with `tagSession()` the latest tag replaces the earlier one.

```typescript
import { renameSession, tagSession } from "@anthropic-ai/claude-agent-sdk";

async function relabel(sessionId: string) {
  await renameSession(sessionId, "Draft");
  await renameSession(sessionId, "Final"); // "Final" wins

  await tagSession(sessionId, "todo");
  await tagSession(sessionId, "done");     // "done" wins
}
```

Keep your check only if you want to preserve an existing title or tag, because the newest call overrides it.